A backend engineer inherits a tool that cannot be spread over more machines and wants to understand how a sensible design ends up that way. The first version (v0) of Anthropic's test impact analysis service is an example, as Sachin Malhotra described it in September 2026. The service records test results from CI runs and uses that history to choose which tests run on each pull request. All of it ran as a single process. The reason was that keeping a running history per test meant a single writer had to apply the results. That requirement prevented the team from horizontally sharding, that is, from dividing the work among multiple workers. Anthropic later redesigned the service around an in-memory data store with stateless workers.